`allowedHttpHookUrls` and `allowManagedHooksOnly` both restrict hooks in Claude Code, and they differ in scope. `allowedHttpHookUrls` limits which URLs HTTP hooks can target, and it can go in any settings file: user, project, local or managed. `allowManagedHooksOnly` runs only the hooks that the organization deploys, and it is valid solely in managed settings, the settings deployed by that organization.